The deal-screening skill in Anthropic's anthropics/financial-services repository gives Claude two instructions about reporting problems with a deal. One reads: "Be direct about red flags. Don't bury concerns". The other reads: "If financials seem inconsistent or incomplete, flag it explicitly". Both appear among the skill's "Important Notes" and apply when Claude screens inbound deal materials against a private equity fund's investment criteria.